**Advisor tool calls carry no question**

The advisor tool in the Claude API (beta) is invoked without arguments. When the executor, the model doing the task, wants guidance from the stronger advisor model, its `server_tool_use` block has `name: "advisor"` and an empty `input`. Picking the moment is up to the executor, just as for any other tool in the `tools` array. Context is handled by the server, which passes the executor's transcript to the advisor as quoted material.